Nadia, a QA lead, is about to sign off on a billing agent that her team built in Python with Anthropic's Agent SDK. Reading transcripts by hand no longer scales, so she goes looking in the SDK for a command that tests the agent's quality automatically.

According to Anthropic's Agent SDK workshop, the SDK doesn't have a built-in eval harness yet. An eval harness is code that runs an agent against test cases and grades the results. For production agents, most teams build a simple one themselves, in three parts. They keep a list of `(prompt, expected_behavior)` pairs, they run the prompts through the agent, and they have a model judge the outputs. One of Nadia's pairs might match a question about a duplicate charge with the expectation that the agent looks up the invoice before answering.